Kwame copies the address that his weather app's services use for sending traces, `https://gateway.example.com/otlp/v1/traces`. He is about to use the whole string to get Claude spans into the same collector.

For a telemetry destination in the Claude API (a registered OpenTelemetry endpoint, created with the beta `POST /v1/organizations/telemetry_destinations`), he should trim the address first. `endpoint_url` is a base URL. A path prefix such as `/otlp` is allowed, but the per-signal path `/v1/traces` should be left off, because the API appends it on delivery.

```json
{
  "endpoint_url": "https://gateway.example.com/otlp",
  "workspaces": {"type": "all"}
}
```

With this body, the API adds `/v1/traces` after `/otlp`, which gives the address Kwame started from. The exception is a destination with `traces.endpoint_url` set, where the API uses that full URL for traces and appends nothing.